# Log-reading exercise: three rejected effort changes

Each case below is a 400 response to a per-message effort change, the Claude Messages API beta in which an empty `system` message carries `output_config.effort` to set a new level mid-conversation. Three causes are documented: a missing beta header, a model without support, and thinking being off on certain models. Name the cause before reading the answer.

**Case 1, Claude API.** The log shows `messages.2.output_config: Extra inputs are not permitted`.

*Answer:* the request lacked the `mid-conversation-output-config-2026-07-01` beta header. The number in the path is the position of the `system` message in `messages`, here index 2. On the Amazon Bedrock InvokeModel API (`bedrock-runtime`), the same value belongs in the body's `anthropic_beta` array instead of a header.

**Case 2, Amazon Bedrock, Claude Opus 5, beta value present.** The log shows `Extra inputs are not permitted`.

*Answer:* the model is the problem. Amazon Bedrock returns this wording for Claude Opus 5 and for models that lack the feature, such as Claude Fable 5. It does not use the message about per-turn effort support, so on Bedrock this text calls for a check of the model as well as the beta value.

**Case 3, Claude API, Claude Haiku 5.5.** The error says that effort cannot change when thinking is disabled, and the request contained `thinking: {"type": "disabled"}`.

*Answer:* thinking is off. Drop the `thinking` field (`Thinking` in C# and Go) or send `thinking: {"type": "adaptive"}`. Claude Opus 5 rejects the same `disabled` setting, and Claude Sonnet 5.5 gives this error for `thinking: {"type": "between_tools"}`.